**How do I keep a half-written argument out of my file-writing tool when Claude's output gets cut short?**

Schema validation is not enough, because a truncated input can still pass the Zod schema of a `betaZodTool`. In the TypeScript SDK's streaming beta tool runner, examine each finished turn before the runner executes anything. A message that has a `tool_use` block and a `stop_reason` other than `tool_use` or `pause_turn`, for example `max_tokens`, must stop the loop:

```typescript
class TruncatedToolInput extends Error {}

const message = await messageStream.finalMessage();
const hasToolUse = message.content.some((b) => b.type === "tool_use");
if (hasToolUse && message.stop_reason !== "tool_use" && message.stop_reason !== "pause_turn") {
  throw new TruncatedToolInput(`tool input cut off by ${message.stop_reason}`);
}
```

`messageStream` is the item from the outer loop over the runner. If you have retry logic, make it rethrow `TruncatedToolInput` rather than re-issue the turn.